Before drafting an approved list of MCP servers, an operations analyst circulates a spreadsheet asking teams which ones they use with Claude Code. Replies are sparse and out of date. Telemetry gives her real usage instead. With OpenTelemetry export configured, Claude Code can record which MCP servers and tools users invoke. She also sets this variable:

```text
OTEL_LOG_TOOL_DETAILS=1
```

With it, MCP server names and tool names are included in tool events and on the cost and token counters. She then aggregates those names in her collector, the system that receives the exported data, to see which servers people actually connect to. Both parts are needed: the OpenTelemetry exporter sends the data, and `OTEL_LOG_TOOL_DETAILS=1` adds the names to it.